**I'm auditing which hosts a Claude Tag Bundle lets Claude reach. If I list its domain entries through the API, is that the whole picture?**

Not quite. The list of domain entries (host allow and block rules) omits any host that a credential allows, so your audit has to read the Bundle's credentials too.

The list does cover more than what your scripts created: entries that someone added in claude.ai appear in it as well. Some entries can be read-only, and the API can neither update nor delete those. Each entry object has a `read_only` field you can check. All of this applies to the Claude Tag API, a beta offered only to Claude Enterprise organizations.